**Fallback credit token: absent versus `null`**

A fallback credit token is what a Claude refusal can carry for a later retry to redeem, as part of the fallback credit beta. A refusal may lack one in two ways. When the field is absent altogether, the fix is to send the `fallback-credit-2026-07-01` beta on the first request. When the field is present but `null`, the usual cause is a request that read nothing from the cache. Either way, the retry goes out without a token.